# Worked example: extending a Claude Code managed policy at Acme

Acme's administrator has two goals for the company's Claude Code machines, which already carry a `managed-mcp.json`. The `acme-guard` plugin's mods should run ahead of any mod a developer installs, and developers should get their claude.ai connectors back.

**Goal one.** The administrator writes `managed-settings.json` so that it registers the `acme-tools` marketplace from a directory, enables the plugin, and prepends it:

```json
{
  "extraKnownMarketplaces": {
    "acme-tools": {
      "source": { "source": "directory", "path": "/opt/acme/claude-plugins" }
    }
  },
  "enabledPlugins": { "acme-guard@acme-tools": true },
  "prependPlugins": ["acme-guard@acme-tools", "sec-default@builtin"]
}
```

`prependPlugins` names the managed plugins whose mods come before all user-installed mods, and the array order is the run order. The second entry matters: once this key is set in managed settings, `sec-default@builtin` has to be listed for the built-in guard to be kept.

**Goal two.** The deployed `managed-mcp.json` holds exclusive control of MCP servers, which suppresses the claude.ai connectors that Claude Code fetches itself. The administrator adds `"allowAllClaudeAiMcps": true` to the same managed file, and those connectors load alongside the managed servers.

**What stays restricted.** Acme's `allowedMcpServers` and `deniedMcpServers` lists govern the newly loaded connectors too, so a denied connector does not return. Acme also runs cloud sessions on a self-hosted runner whose host has a `managed-mcp.json`. Connectors delivered to those sessions are still suppressed after the change.